**Q: I maintain a Claude Code plugin whose hook interpolates `${user_config.*}` values into a shell command. It's now being rejected. What's the supported way to pass those values?**

Claude Code 2.1.207 began rejecting `${user_config.*}` in shell-form commands as a shell-injection fix. The rule covers plugin hooks, monitors and the MCP `headersHelper`, and the replacement depends on which one you have.

For a hook, there are two options. Switch to exec form, where the command's arguments go in an `args` array, or read the value from `$CLAUDE_PLUGIN_OPTION_<KEY>`.

For a monitor or `headersHelper`, read the value inside the script itself, either from a config file or from the server's `env` block.